An action that never reaches the plugin hook able to block it, or whose hook never manages to return an answer, is refused by Claude Code rather than allowed to proceed. Where a tool had already executed, Claude Code holds back the tool's result. This refuse-on-failure handling of plugin hooks was introduced in Claude Code 2.1.299, released October 14, 2026.